**Readiness review: four checks before an S3 bucket stores Sealed Safety Data**

A platform team can run this review before it sets up customer-owned storage, the feature of Enterprise Frontier Safeguards (EFS, in beta) that keeps a workspace's Sealed Safety Data in a bucket in the team's own cloud account. The checks apply to Amazon S3.

**1. People and access.** Name the Organization Admin in the Claude Console who will get the setup file and connect the bucket. Confirm that the organization has EFS. The evidence is an Enterprise Frontier Safeguards entry with a **Configure** button on the Console's Programs page (https://platform.claude.com/settings/programs).

**2. The cloud account.** Record which account will hold the bucket. Anthropic's recommendation is a dedicated account that contains this bucket alone and that has never served another Anthropic organization for customer-owned storage. An account with other buckets in it can also be used.

**3. Cleanup jobs.** Ask the team that manages the account whether any automation could remove the bucket, its encryption key, or the roles that give Anthropic access. Some test accounts run a cleanup job. Losing any one of the three resources stops the bucket from working.

**4. The organization.** Verify that this is the Anthropic organization that should keep the bucket. The first use ties the bucket, its name, its key, and its roles to that organization, and the tie should be treated as permanent. First use means selecting the bucket for a workspace and saving, creating a workspace with it, or, in the API, sending the first attach request that succeeds. No plan should count on a second Anthropic organization using those resources for customer-owned storage.